**Q: I saw something called m5-onboard in Anthropic's plugin repo. What does it actually do?**

m5-onboard is a skill in the cwc-makers plugin, which lives in the anthropics/claude-plugins-official repository on GitHub. It automates end-to-end onboarding for an M5Stack ESP32 device that has just been plugged in, and it covers the Cardputer, Cardputer-Adv, Core, CoreS3 and Stick. The workflow has four parts: it detects the device on USB, identifies the model, flashes the UIFlow 2.0 firmware, and pushes a bundle of MicroPython apps onto the device's `/flash/` directory. After that last step, the board boots into user software. The apps shipped in the bundle are Claude Buddy, Snake and Hello.